**Mercado Libre's Move to Claude Code**

Mercado Libre operates in 18 countries, and Anthropic's customer case study describes it as the leading e-commerce and financial technology company in Latin America. Its software runs across 40,000 microservices, and each of them needs routine upkeep: version migrations, dependency patches and test coverage. The company rolled out Claude Code across its engineering organization so that Claude would carry this maintenance work and the team could ship faster.

The choice followed a comparison. According to the case study, Mercado Libre evaluated multiple AI providers, looking for one that could autonomously handle more of its operational burden and make its engineers more effective. It then put Claude Code to use at two levels. The first is the company's most demanding workloads, namely codebase migrations, automated code review and test generation. The second is the productivity of individual developers.

Adoption began early. Mercado Libre became one of the earliest adopters of Claude Code in 2025, and by the time Anthropic published the case study, more than 23,000 developers across the organization were using it.

Beyond what single developers do, Claude also ran the company's wide-scale autonomous changes. Over the year before the case study, agents working under human oversight reviewed more than 500,000 code submissions. In the same period they migrated roughly 9,000 services to newer platforms, which is the kind of infrastructure upkeep the rollout was meant to shift onto Claude.